**`stopReason` values in MCP sampling**

`stopReason` tells a Model Context Protocol (MCP) server why the client's LLM stopped generating in a sampling result, if the reason is known. The specification defines four values:

- `"endTurn"`: the participant is yielding the conversation to the other party.
- `"stopSequence"`: generation encountered one of the requested `stopSequences`.
- `"maxTokens"`: the token limit was reached.
- `"toolUse"`: the model wants to use one or more tools.

The list is non-exhaustive, and implementations MAY provide their own arbitrary values. Sampling is deprecated as of protocol version `2026-07-28`.